**Q: How does the session token get into the sandbox in the claude-quickstarts OpenShell demo? Environment variable? Mounted file?**

Neither; it arrives over stdin. A claimed work item carries a `secret` that bundles the session token with other tokens the worker does not use. The host script `on-work.sh` keeps the session token, drops the rest, and pipes the result to the worker, `ant beta:worker run`, which reads it from `--work-secret-file /dev/stdin`.

The token is never in a file, on a command line, in the sandbox definition that the NVIDIA OpenShell gateway stores, or in the worker's environment. The demo's README still says to treat it as readable by the agent, because it sits in the worker's memory and the agent's shell runs as the same user.